**Changing which Plugins a Claude Tag Bundle holds**

An organization that wants a different set of Plugins in one of its Claude Tag Bundles sends a POST request to the Bundle's `plugins` path in the Claude API:

```
POST /v1/organizations/claude_tag/bundles/{bundle_id}/plugins
```

The list that is sent takes the place of the Bundle's existing list in full. This beta organization method is named Update Bundle Plugins. It answers with a 400 error when the target is one of the Bundles managed in claude.ai.